Tooling that handles possible-misuse reports for Enterprise Frontier Safeguards (EFS, in beta) on Claude Models on Google Cloud (Google managed) should expect UUID identifiers with no `rvc_` prefix. It should read from `gs://YOUR_BUCKET/review-cases/` and write to `gs://YOUR_BUCKET/review-responses/`, neither of which includes an organization ID. It also can't call the Safety Cases API, which this platform doesn't offer. All three points are how EFS Safety Cases differ on Google Cloud.